**Q: I always assumed an MCP server's name was just a label, so I named mine `localhost:8080`. It worked on Claude Opus 5. Why does Claude Opus 5.6 give me a 400?**

The name is checked on Claude Opus 5.6. When you use the MCP connector, the Claude API feature where you list servers in `mcp_servers`, Claude Opus 5.6 refuses certain server names with a 400 error. Yours is an example of a rejected name, because `localhost:8080` has a colon in it.

A short name built from ASCII letters, digits, hyphens, and underscores is safe and needs no change when you migrate. `example-mcp` fits that pattern. Pick a name like that for your server, and look through your other server names for characters outside that set before you switch models.